# Choosing a `shell` value for a Claude Code skill

A skill in Claude Code can contain injected commands, written `` !`<command>` ``, whose output replaces them before Claude reads the skill. The frontmatter key `shell`, combined with the environment, decides which tool runs them.

| Situation | Result |
|---|---|
| `shell: powershell` and the PowerShell tool is enabled | PowerShell tool |
| `shell: bash` and bash is unavailable | Invocation fails before any command runs |
| Any other combination, bash available | Bash tool |
| Any other combination, bash unavailable | PowerShell tool |

Set `shell: bash` when the commands need bash. On Windows without Git Bash, the user sees ``Skill <name> requires bash (`shell: bash` in frontmatter) but Git Bash was not found``. Leaving the key out lets such a machine fall back to the PowerShell tool. With `shell: powershell`, remember that if the PowerShell tool isn't enabled and bash is present, the Bash tool runs the commands.

Both tools treat injected commands like Claude's own shell commands:

- **Directory:** commands start in the session shell's current working directory, which follows Claude's `cd` calls. Anchor fixed paths with `${CLAUDE_SKILL_DIR}` or `${CLAUDE_PROJECT_DIR}`.
- **Time:** the Bash tool's default limit of 2 minutes applies per command. A timed-out command that gets backgrounded lets the skill render, and the injected text identifies the background task and its output file. One that is never auto-backgrounded is killed, aborting the invocation.
- **Size:** output beyond the inline ceiling comes back as a file path plus a short preview, not cut-off text.

The PowerShell tool shares the timeout, backgrounding and output-ceiling rules. With the default `bash` shell, stderr is also folded into stdout and lands in the injected text.